**The first run looks frozen**

Several minutes after launching an agent that is supposed to build an app, a hobbyist named Wen sees little progress and wonders whether to kill the process. Wen is running the Autonomous Coding Agent Demo, found in the `autonomous-coding` folder of Anthropic's claude-quickstarts repository, for the first time.

According to the demo's README, an apparent hang on the first run is normal. The first session belongs to the initializer agent, which reads `app_spec.txt` and generates 200 detailed test cases in `feature_list.json`. Writing all of them out takes significant time.

Wen can check that nothing is stuck by watching for `[Tool: ...]` output, which confirms that the agent is working. Later sessions are slow too: each coding iteration can take 5-15 minutes, depending on complexity.